A scholarship office's developer has an agent that pulls transcripts and forms one call at a time before recommending a decision. Results are due weekly, so he wants to send everything at once.

The Claude Batch API accepts only independent, single-shot requests, and the Claude Cookbook's cost guide (August 9, 2026) shows the conversion. Pre-fetch every record the loop could have requested and inline them into one request per task. Keep an explicit cache breakpoint on the shared system prompt. Attach only terminal tools, the ones that record a decision. Batch cache hits are best-effort. The guide's Sonnet requests omit `tool_choice`, because forcing a call suppresses the thinking pass. In this Python sketch, `SONNET` holds the model ID and `casefile(c)` returns the inlined records:

```python
params = {
    "model": SONNET,
    "max_tokens": 16_000,
    "thinking": {"type": "adaptive"},
    "output_config": {"effort": "medium"},
    "system": [{"type": "text", "text": SYSTEM_PROMPT,
                "cache_control": {"type": "ephemeral"}}],
    "tools": terminal_tools,
    "messages": [{"role": "user", "content": casefile(c)}],
}
```